**Oops. I started a worker for our self-hosted Claude Managed Agents server and forgot to export the base URL first. Its environment key went to `api.anthropic.com`. What now?**

Replace that environment key. On a server with single sign-on, creating environment keys belongs to the `admin` role and the server API key, so a caller with the `developer` or `user` role needs an administrator for it.

This can happen because `ant beta:worker` commands ignore `--profile`, and without `ANTHROPIC_BASE_URL` the `ant` CLI can send a request, along with any key in it, to `api.anthropic.com`. Before you start the worker again, set the variable to the URL you used with `cma-server-admin login`:

```bash
export ANTHROPIC_BASE_URL=https://cma.example.com
```